Mei is building a study tool that quizzes students from textbook chapters. Her prompt asks Claude to copy out a quote after each answer, and her code searches the chapter for that string. Before replacing this workaround, she is completing a comparison table of Claude features, and one column covers HIPAA status.

The replacement is citations, the Claude API feature in which the API extracts the supporting passage and returns it as `cited_text`. In her table, the HIPAA entry for citations is "Eligible": the feature is eligible for HIPAA readiness, and the applicable endpoint is `/v1/messages`. The neighboring zero data retention entry is also "Eligible," and that one carries a note that restrictions apply to Covered Models.

To switch, Mei sends each chapter as a `document` block with citations enabled in a Messages API request. She might also save money, because `cited_text` does not count toward output tokens.